Mei, a volunteer at a local history society, has converted hundreds of newsletter passages into long lists of numbers so that the right passage can be found and given to Claude. She keeps them in a spreadsheet, one row per passage, and has no good way to ask which row most resembles a new question.

A vector database is the tool for that job. It is a specialized database optimized for storing, comparing and searching through long lists of numbers such as embeddings, the numerical representations of text. In a retrieval-augmented generation (RAG) pipeline, each chunk's embedding is normalized to a magnitude of 1.0 and then stored in the vector database ahead of time. When a member later asks something, Mei's code embeds the question and asks the database for the closest stored embedding. The matching chunk then goes into the prompt for Claude.